Self-managed sandboxed execution buys two things and costs several. As a way to implement programmatic tool calling (Claude invoking tools from code) without Anthropic's managed version on the Claude API, it provides safe execution on your own infrastructure and full control over the environment. In exchange, it is complex to build and maintain, and you manage the inter-process communication as well as the infrastructure. Tools that require external resources add one more piece: a protocol for running those tool calls outside the sandbox.